How effectively Claude routes support tickets rises and falls in direct proportion to the clarity of the categories in the system. Loosely defined classes limit routing quality, and sharply defined ones raise it. For this reason, a team building ticket routing with Claude should draw up a carefully defined list of what customers may be asking for, known as its user intent categories.